Apply, finish, or wait: these are the three possible next moves for a company on Claude Models on Google Cloud (Anthropic managed) that hasn't reached the terms for the beta Enterprise Frontier Safeguards. Applying is next when the feature's card in the Verification Portal reads **Apply**. An application already exists when it reads **View**, and then **Finish setup** on the application's page opens the way to the terms. With no such button, the decision is what you wait for. The Anthropic account team or support handles a portal that won't open and any unexplained lack of access.